The text editor tool's schema stub, the short `type` and `name` object included in Claude API requests, is not the same for every Claude model. Which stub is correct depends on the model being called. Tool version strings for all model versions are listed at https://platform.claude.com/docs/en/agents-and-tools/tool-use/text-editor-tool, which is the page to check when matching a stub to a model.